Holding off on certificate revocation is sometimes the required move after a leak on a Claude Enterprise MCP tunnel. Suppose a research preview tunnel displays a **Beta token** or the banner "Use connect tokens for this tunnel", and the response calls for checking a tunnel. Request that check from the Anthropic account team, and leave every certificate unrevoked in the meantime, whenever the tunnel to be checked is on a release earlier than 3.0.0.